**Q: I pointed Claude Code at our custom CA bundle. If one certificate in there is unreadable, does it throw out the whole file?**

No. Claude Code reads custom certificate authority (CA) certificates from the `NODE_EXTRA_CA_CERTS` file and keeps the ones it can read completely. In that partial case it shows:

`Claude Code used only the certificates that it could read in full from the NODE_EXTRA_CA_CERTS file`

The whole file is ignored when it contains no readable certificate at all. That case has its own message:

`Claude Code ignored all of the NODE_EXTRA_CA_CERTS file: it holds no certificate that Claude Code can read`

Either way you get a notice, and its wording tells you whether some certificates or none were used.